Users of a trip planning assistant on Claude Fable 5 complain that vague requests produce long deliberations: settled facts get worked out again, a chosen destination is reopened, and every option is listed before anything gets done.

A short instruction in the prompt keeps Claude Fable 5 from overplanning when a task is ambiguous:

```text
When you have enough information to act, act. Do not re-derive facts already established in the conversation, re-litigate a decision the user has already made, or narrate options you will not pursue in user-facing messages. If you are weighing a choice, give a recommendation, not an exhaustive survey. This does not apply to thinking blocks.
```

Each clause addresses one of the complaints. The last sentence exempts thinking blocks, where the model's reasoning goes, so the instruction does not constrain Claude Fable 5's reasoning there.